**Partial progress survives an interrupted log check**

When rate limiting, server errors or network faults last longer than the verifier's retries, a scheduled `run` against the beta Access Transparency transparency log writes what it had verified to the state file and ends unfinished. An unexpected response has the same effect. The remedy is another run, unless the condition keeps recurring after an earlier run succeeded, which calls for escalation. `axt-verify`, Anthropic's open-source verifier, signals this outcome with exit status `3`.